A heating and cooling contractor has a draft that reads "Valued customers: we handle all HVAC issues. Call, email, or visit today." It sounds like every other ad, and he cannot tell what to fix.

The ad-manager skill in Anthropic's Small Business plugin gives Claude a four-part structure for local service ads:

1. Say who the ad is for, in their words. A named local group such as "Bergen County homeowners" beats "valued customers."
2. Name the actual problem. "AC quit in the middle of a heat wave" beats "HVAC issues," because specific beats broad.
3. Say what happens next, as a real, small step.
4. Give one call to action, not three.

Held against that list, his draft fails on the audience, the problem and the three competing requests, so those are the lines to rewrite.